Tuning how output is sampled and fully switching thinking off are two things a Claude Sonnet 5.5 request cannot ask for. Either attempt ends in a 400 error instead of a response. On the sampling side, the fields to remove are `top_k`, `top_p` and `temperature`, and a single one left in place still causes the failure. On the thinking side, the value that Claude Sonnet 5.5 rejects is the type `"disabled"`.